**`input_tokens`, `cache_read_input_tokens` and `cache_creation_input_tokens`**

These three fields on a Claude API response's `usage` object add up to the total tokens in context for that request. `cache_read_input_tokens` counts tokens read from the prompt cache, `cache_creation_input_tokens` counts tokens written to it, and `input_tokens` supplies the remaining part of the sum. In the Anthropic Python SDK, with `r` as the response:

```python
u = r.usage
seen = (
    (u.input_tokens or 0)
    + (u.cache_read_input_tokens or 0)
    + (u.cache_creation_input_tokens or 0)
)
```

The `or 0` treats an empty field as zero.